Tomás, a contractor reviewing a furniture retailer's Claude connector, finds the team debating the wording of the JSON error that their server sends to logged-out users. They believe Claude reads that text to decide whether to offer a login.

In lazy authentication, where an MCP server asks for sign-in only when a protected tool is called, the refusal Claude expects looks like this:

```http
HTTP/1.1 401 Unauthorized
WWW-Authenticate: Bearer error="invalid_token", error_description="Authentication required for this tool", resource_metadata="https://example.com/.well-known/oauth-protected-resource/mcp", scope="orders:read"

{"error":"invalid_token","error_description":"Authentication required for this tool"}
```

The `401` status and the `WWW-Authenticate` header carry the signal, and the body is only advisory. Tomás points the team to the status line and the header, including the `resource_metadata` URL where Claude looks up the authorization server.